The Krea plugin for Claude has five components. The first is a connector named Krea, which connects to api.krea.ai. The other four are skills: faceless-video, krea-generate, krea-marketing, and krea-motion. All five appear under "What's included" on the plugin's page in the Claude marketplace, so adding the plugin brings the connector and the skills together.